Curious whether Claude's shell access was really fenced in, Keiko, a QA tester, typed `!` at the Claude Code prompt followed by a command that wrote a file outside her project. It worked, and she concluded that the protection was broken.

Her test did not necessarily exercise the sandbox. Claude Code's Bash sandboxing has the operating system limit where Claude's shell commands can write and which hosts they can reach, yet some shell commands can still run unsandboxed while it is on. Commands typed after `!` at the Claude Code prompt are one example. Others are commands she excludes from the sandbox, commands Claude retries outside the sandbox, and commands Claude runs when sandboxing fails to start.

If Keiko wants limits on these too, she can run Claude Code (local mode) in a container or virtual machine with a network allowlist.